Cost, accuracy and response time are the three factors that decide which Claude model should route support tickets, and they are traded off against one another. Claude Haiku 5.5 (`claude-haiku-5-5`) leads current models on two of them, being both the fastest and the most cost-effective. A team whose classification problem involves deep subject matter expertise, many intent categories or complex reasoning may pick the larger Sonnet model instead.